A ski resort's trip-planning agent uses a model under an in-house ID on a self-hosted Claude Managed Agents server. The developer tries to put a spending limit on a guest's session and finds that this session can't take one.

The cause is a missing price. A session budget is available only when every model of the session has a price; one unpriced model is enough to rule it out. An ID that the operator added or mapped needs its own price whenever it doesn't start with a known model's ID.

The fix goes in the YAML settings file, under `pricing`, then `models`, then the ID. For an ID such as `acme-sonnet`:

```yaml
pricing:
  models:
    acme-sonnet:
      input: "3"
      output: "15"
```

Both values are US dollars per million tokens, in quotes. Restart the servers after the edit and check that they started.